The parent-organization key, a Compliance API key belonging to a parent organization, is enough to verify the Access Transparency transparency logs of that parent's child organizations. No additional key per child is required. The condition is enrollment: the key reads the log of a child organization only if that child is enrolled. The transparency log is the beta, append-only, signed record of Access Transparency events that Anthropic maintains, and it is read with the same key and scope used for the Activity Feed. The parent names the child it wants by passing `organization_id`.